**Q: I've been going back and forth on this all week. For my MCP server, should I wrap every API endpoint as a tool or build a few higher-level tools for specific jobs?**

Anthropic's mcp-builder skill, a guide to building MCP (Model Context Protocol) servers in the anthropics/skills repository, advises balancing the two. Comprehensive API endpoint coverage gives agents the flexibility to compose operations themselves. Specialized workflow tools, the higher-level kind you describe, can be more convenient for specific tasks.

Which performs better varies by client, according to the skill. Some clients benefit from code execution that combines basic tools, while others work better with higher-level workflows. For the undecided case, the skill gives a default: "When uncertain, prioritize comprehensive API coverage."